**Async tools on the Claude API**

Async tools are a Claude API feature announced by Anthropic. They let an application tell Claude that a tool it called is still running and deliver the result later. Claude can keep working during that interval instead of stopping for each tool. The feature works with Claude Opus 4.8 and newer models. It is generally available on the Messages API and in public beta on Claude Managed Agents, but batch requests and some organizations and platforms don't have it.